June 17, 2026 is the date on which Anthropic announced general availability for a way of reaching the Claude API without a static key. Under this approach, credentials are issued at request time and are both scoped and short-lived. The feature is called Workload Identity Federation, abbreviated WIF, and it is part of the Claude Platform.